`MyBrowser` is Anthropic's example of a hand-written driver, the class that operates the browser for Claude's browser toolset. The toolset class is in beta in the Python and TypeScript SDKs. `MyBrowser` extends `BetaAbstractBrowserToolset20260801` and stores a `backend`, which stands for your own wrapper around a browser automation library such as Playwright. It implements only `navigate`, `screenshot`, `left_click`, `close`, and the state report that every driver needs.

```python
class MyBrowser(BetaAbstractBrowserToolset20260801):
    def __init__(self, backend, **options):
        super().__init__(**options)
        self.backend = backend
```